**Q: Is there a way to manage my QuickNode blockchain setup from inside Claude?**

Yes. QuickNode has a plugin listed in the Claude marketplace under the tagline "Manage blockchain infrastructure right in Claude." Its listing says it brings enterprise blockchain infrastructure management into Claude through a single connector, so one connection covers the work instead of separate ones for each area. That connector exposes a set of tools that Claude can use on the QuickNode side, including ones for endpoints, security, rate limits, logs and billing. The marketplace page, at claude.com/marketplace/plugins/quicknode, has an "Add to Claude" button.